**Workspace scope of custom skills**

Custom skills uploaded through the Claude API are workspace-specific. A custom skill is an expertise package that you create to teach Claude your organization's workflows, as opposed to Anthropic's pre-built skills for Excel, PowerPoint and PDF. The Claude Cookbook lists this workspace scope as the access control point among its security considerations, so the workspace is what governs access to an uploaded skill.